**Admin API key on the service account workspaces endpoint**

*Q: My plan was to reuse our Admin API key to call `GET /v1/organizations/service_accounts/{service_account_id}/workspaces`. It's an organization endpoint, so that key should be enough, right?*

It won't work. List Workspaces For Service Account in the Claude API does not accept Admin API keys. The endpoint requires an OAuth access token that carries the `org:admin` scope, and there are two ways to get one. The first is to log in with that scope:

```bash
ant auth login --scope org:admin
```

The second is to obtain the token through a workload identity federation (WIF) rule. Whichever route you take, the token has to have `org:admin` before you can list a service account's workspaces.